**`CLAUDE_CODE_IDE_SKIP_AUTO_INSTALL`**

`CLAUDE_CODE_IDE_SKIP_AUTO_INSTALL`, set to `1`, stops Claude Code's `/ide` command from installing the IDE extension. It is equivalent to setting `autoInstallIdeExtension` to `false`. Claude Code versions before v2.1.318 have a second trigger: they also install or update the extension when you start `claude` in a VS Code, Cursor or Devin Desktop terminal. The variable stops that behavior too.

```bash
export CLAUDE_CODE_IDE_SKIP_AUTO_INSTALL=1
claude
```